**Designing columns for a connector catalog**

Mei builds an internal catalog page for her Claude Enterprise engineering company showing each connected server, where it came from and how people sign in. She needs to know which fields to map.

Objects returned by List Connectors (`GET /v1/organizations/connectors`, in the beta Connectors API for Claude Enterprise only, with header `anthropic-beta: ce-connectors-2026-09-16`) include:

- `type`: always `connector`.
- `id`: prefixed `mcpsrv_`.
- `created_at`: when the organization added it.
- `name`: the display name, null when it cannot currently be read.
- `installation_source`: `directory` when added from a directory listing, otherwise `custom`.
- `directory_connector`: the listing it came from, null for a custom connector.
- `managed_auth`: whether managed sign-in through the organization's identity provider is on.

Since `name` and `directory_connector` can both be null, Mei keys her rows on `id` and shows a placeholder when either is missing.